Every new menu command in a video-editing suite became another tool for Claude, and the Java plugin's developer now maintains a keyword filter that guesses which tools are relevant to a request. The Claude API provides tool search, a tool for searching among tools, and the Java SDK class for it is `ToolSearchToolRegex20251119`.

Tool search is non-beta. The class is imported from `com.anthropic.models.messages`, and the request is sent with `client.messages()`. It is added like other tools, with its `type` set on the builder:

```java
.addTool(ToolSearchToolRegex20251119.builder()
    .type(ToolSearchToolRegex20251119.Type.TOOL_SEARCH_TOOL_REGEX_20251119)
    .build())
```

The value comes from the nested `Type` of the same class. The class name ends in `20251119` with no separator, while the constant is spelled `TOOL_SEARCH_TOOL_REGEX_20251119`.